**Q: Hi all, first Claude project. My company has Microsoft Foundry running on Azure hosting, and I want an agent that uses a desktop app with mouse and keyboard. What models can I pick from?**

You have seven. What you're describing is the computer toolset, one of the beta browser and computer use toolsets in Anthropic's Python and TypeScript SDKs. On Microsoft Foundry (hosted on Azure), these toolsets run through the Messages API with Claude Opus 5.5, Claude Opus 5, Claude Opus 4.8, Claude Sonnet 5.6, Claude Sonnet 5.5, Claude Sonnet 5 or Claude Haiku 5.5. No other supporting platform has a list this short. Microsoft Foundry (hosted on Anthropic), a separate hosting, lists 14 models, so check which one your company uses.